**My understanding is that Alter Domus let each department pick and set up its own AI tools, then tied them together later. Is that how it went?**

No, the company did the opposite. Alter Domus's technology organization, led by Chief Technology Officer Demetry Zilberg, decided early against letting each team stand up its own AI tools. It built a single platform that every product sits on top of, with one set of guardrails, one place where every AI call is governed, and one library of what has been built. Anthropic's case study of the fund administrator says this platform is built on Claude and runs on Amazon Bedrock, and that governance and data protection were designed in from the start.